Midway through a batch of local session IDs, one Compliance API retrieve or messages call returns a 503 ending in "Try again later." The export should note that ID, finish the other sessions, and come back to it on another run. At that point its transcript walk starts over with no `page` value, since the old cursor lasts only 24 hours from the walk's first page. This is the handling for the retention overrides error, which can persist for an extended period.